# Code review: a batch runner for the browser use tool

This Python function answers the calls that Claude makes with the Claude API's browser use tool (`browser_toolset_20260801`). The helper `handle_browser_action` is application code that runs one member tool, such as `navigate`, and raises an exception on failure.

```python
NOT_EXECUTED = "Not executed: an earlier action in this turn failed."

def process_tool_calls(response):
    tool_results = []
    failed = False
    for block in response.content:
        if block.type != "tool_use" or block.toolset_name != "browser":
            continue
        result = {
            "type": "tool_result",
            "tool_use_id": block.id,
            "toolset_name": "browser",
        }
        if failed:
            result["content"] = NOT_EXECUTED
            result["is_error"] = True
        else:
            try:
                result["content"] = handle_browser_action(block.name, block.input)
            except Exception as err:
                result["content"] = f"Error: {err}"
                result["is_error"] = True
                failed = True
        tool_results.append(result)
    return tool_results
```

**Filtering.** The check on `toolset_name` comes before the dispatch on `block.name`, so routing depends on both values. That matters because a custom tool in the same request may have the same name as a member. If other tools get added, route them where the `continue` is now.

**Failure handling.** An exception becomes an `is_error` result with a text description and sets `failed`. Every block after it is skipped and receives the exact `NOT_EXECUTED` text, also flagged as an error. Claude planned those calls assuming that the earlier ones worked, so running them would be wrong.

**Unknown members.** Make sure the helper raises for a member that is unimplemented or disabled. The `except` branch then produces an error result, and the block is not dropped.

**Change before production.** Results for navigation and tab-management calls should also carry a `browser_state` block, which reports tab state. Confirm that the handlers add it.